Use cases, problem statements, and functional and non-functional requirements written by enterprise practitioners about the Model Context Protocol (MCP) serve as input to other groups and carry no binding force. This follows from the type of group that writes them: the MCP Enterprise Interest Group is chartered as an Interest Group, and in that capacity it issues no binding deliverables.